**Brackets in a tool parameter name**

*MCP tool takes an argument called `filter[status]`. Valid in a Managed Agents custom tool schema?*

No. In Claude Managed Agents (beta), property names inside a custom tool's `input_schema` may contain only letters, digits, underscores, dots and hyphens, and must be 1–64 characters long. Square brackets fall outside that set, as do spaces. Names such as `filter.status`, `filter_status` or `filter-status` fit:

```json
{
  "type": "object",
  "properties": {
    "filter.status": { "type": "string" }
  }
}
```

Most schemas from a wrapped MCP server pass through unchanged, so rename any property that breaks the rule before you declare the tool.